**Q: How do I show a live roster of everyone in a Zoom Video SDK session in my React app, including who has their camera on?**

Call `useSessionUsers()` from `@zoom/videosdk-react`. According to the React Hooks reference in the Zoom plugin for Claude, this hook provides real-time access to all session participants with reference stability. What you get back is an array of Participant objects, with fields such as `userId`, `displayName` and `bVideoOn`. The ID works as the React key, `displayName` gives the label, and `bVideoOn` tells you whether video is on:

```tsx
const participants = useSessionUsers();

participants.map(p => (
  <div key={p.userId}>
    {p.displayName} - {p.bVideoOn ? 'Video On' : 'Video Off'}
  </div>
));
```